"Just delete the Secret and rerun Helm," a colleague suggests. The podcast network's transcript-editing agent has just had its database restored, and `helm upgrade` fails even though the servers are ready.

That advice is right under one condition. In self-hosted Claude Managed Agents on Kubernetes, a Job checks each environment's key against the database after the servers start. Read that Job's log first. If it says `Secret {namespace}/{name} records key {key}`, delete the Secret that it names:

```bash
kubectl -n <namespace> delete secret <name>
```

Then run the server's `helm upgrade` once more. It recreates the deleted Secret with a new environment key, which replaces the key that the restored database doesn't contain.

If the log shows any other error, the Secret stays. Fix the error that the log reports.